**Tenant-identity re-check in Update Federation Rule**

The Claude API's Update Federation Rule endpoint re-checks the tenant-identity requirement on every update to rules on well-known shared issuers (GitHub Actions, GitLab, Buildkite, Terraform Cloud, Google). If the stored `match` doesn't yet constrain tenant identity, any update, even a rename or description change, must supply a conforming `match` in the same request. Conforming means using an identity-bearing claim, a tenant-pinning subject prefix, or a CEL condition referencing an identity claim. The prefix shown is a placeholder.

```json
{
  "name": "prod-deploy-pipeline",
  "match": {
    "subject_prefix": "repo:YOUR_ORG/..."
  }
}
```